Finding out who registered and who attended a session takes two different Zoom Events OAuth scopes. Listing registrants uses `zoom_events:read:list_registrants`, while listing a session's attendees uses `zoom_events:read:list_session_attendees`, and either scope is also offered with `:admin` on the end. Although the second endpoint concerns sessions, the Zoom plugin's Granular OAuth Scopes reference, in Anthropic's knowledge-work-plugins GitHub repository, files both of them under the Registrants group, which has only these two entries.